While Claude works through a long test run, Deshawn, a QA engineer, scrolls up to study a stack trace from ten minutes earlier. He worries that the next burst of output will drag him away mid-sentence, so he has been pasting traces into a text editor first.

That workaround is unnecessary in Claude Code's fullscreen rendering, a research-preview mode he can enter with `/tui fullscreen`. The mode has auto-follow, which keeps the view at the bottom as output arrives, and scrolling up pauses it. New output then no longer pulls him back down. The view also remains where he left it when the response finishes streaming.

Once he has finished with the trace, he resumes following by clicking the `Jump to bottom` button, scrolling to the bottom, or pressing `Ctrl+End`, though that shortcut doesn't reach Claude Code from a Mac keyboard.